**Q: I'm new to protocol writing and working from the FDA template in the clinical-trial-protocol skill. Does the efficacy part cover how the drug or device is given and who runs the assessments, or just outcomes?**

It covers those too. Section 8.1 (Efficacy Assessments) of the template in anthropics/healthcare asks for the procedures for administering the study intervention (the drug, biologic or device) and the follow-up procedures afterward, such as assessing vital signs. Specifics about later follow-up visits and unscheduled visits belong there as well. Authors should note whether a specifically qualified person, for example a physician or psychologist, should perform any assessment. For participants who discontinue or withdraw early, the template says it is important to capture the rationale during the final visit.